An agent pause, in Claude Managed Agents risk detection, is an action an administrator takes against a flagged agent as a whole. It stops every session of that agent that is currently running. It also blocks any new session from starting. Finally, it ends the sandboxes belonging to all of the agent's sessions, which covers more than the ones that were running. Resuming the agent later does not restore those sandboxes.